Two Claude Code sessions that you run side by side may need to touch the same files. Giving each one its own git checkout keeps their edits apart. You launch Claude in the isolated checkout, choose what is copied in, and clean up once the work is over. These separate checkouts are called worktrees.